Looking up a birthday, changing a grocery list, or updating a meal plan are the kinds of actions Claude can take through one marketplace plugin. The plugin's own listing says Claude can both find and update everything stored there, from notes, tasks and reminders to calendar entries, recipes, watchlists and habits. That plugin is Beckett, at claude.com/marketplace/plugins/beckett.